**Finding out which skills are available through the Claude API**

A developer who wants to enumerate skills over the Claude API sends a `GET` request to `/v1/skills`. The results arrive in pages: one call returns a batch of skills plus a token that points to the next batch, or `null` when nothing remains. This operation is named List Skills.

```bash
curl https://api.anthropic.com/v1/skills \
    -H 'anthropic-version: 2026-10-21' \
    -H "Authorization: Bearer $ANTHROPIC_API_KEY"
```